The `steward:` block in the front matter of `.claude/skills/steward/SKILL.md` is where a github.com repository lists bots for Claude's PR Steward. Create the file on the default branch if the repository has none, and begin the front matter on the file's first line. If the file already has front matter, add only the block. Each entry in `bot_authors` is `bot:` followed by the login without `[bot]`, so `renovate[bot]` is written like this:

```yaml
steward:
  bot_authors: ["bot:renovate"]
```